Every Friday, Dmitri types out the same long, multi-step set of instructions in Claude Code to check his game studio's build, and two colleagues keep asking him to paste it for them.

A Claude Code skill solves this: it is a reusable interface for a complex multi-step workflow that runs repeatedly. Dmitri defines it once in `.claude/skills/`. After that, anyone can invoke it with `/skill-name`, substituting the skill's own name, or Claude can load it automatically when a task matches its description. Anthropic's subagents guide says skills fit well when certain actions get run regularly, when different team members need access to the same complex operation, and when standardizing how tasks are performed across the team matters. Dmitri's weekly routine meets the first two directly.